A data connector, for example a warehouse or a CRM, is required before an organization can reuse approved queries or share dashboards that show results from the sharer's connections in Claude Data. The organization also has to be on a Team or Enterprise plan. With those conditions met, the features can be used on web, on desktop, and on mobile. Anthropic's names for them are certified queries and live sharing.